The ppt-template-creator skill belongs to the financial-analysis vertical plugin in Anthropic's anthropics/financial-services GitHub repository. It takes a PowerPoint template supplied by a user and turns it into a self-contained, reusable skill that can generate presentations later. Its output is a skill, not a slide deck. The skill's description restricts it to one situation, saying to use it "ONLY when a user wants to create a reusable skill from their template." A user who simply wants a presentation made is directed to the `pptx` skill.